**Reading a second `SKILL.md` during an active skill**

While a skill from an MCP server is active, the model may read another `SKILL.md` as one of its supporting files. That read leaves the second skill inactive, and the frontmatter at the top of the file takes no effect. Turning the second skill on requires new consent from the user, which the host is obliged to obtain first. This is how the MCP Skills extension handles activation of a nested skill.